**I've written a few Claude Code skills myself and I'm curious how the main launch-your-agent one is organized. What stages does it move through, and what does it bundle?**

In the anthropics/launch-your-agent repository, the main skill sits in `.claude/skills/launch-your-agent/` and has 4 phases, in this order: interview → stage & launch → grade & iterate → run without you. Together they take a founder from describing an idea to an agent on Claude Managed Agents that operates on its own. Alongside the phases, the skill carries a set of references: interview mapping, verified API call shapes, an examples bank and an overview template.